A vendor sells lab software that pulls figures out of PDF research papers. One customer runs Claude on Amazon Bedrock (bedrock-runtime), and another uses Claude Models on Google Cloud (Google managed). The developer would like a single way to hand over papers that works for both.

The two platforms share the same terms for PDF support: it is available for all models through the Messages API, with base64 sources only. A base64 source means that the paper is encoded and placed in the request itself. The content block has this shape, shown in Python, where `pdf_data` is the encoded string:

```python
{
    "type": "document",
    "source": {
        "type": "base64",
        "media_type": "application/pdf",
        "data": pdf_data,
    },
}
```

One encoding routine can therefore produce the block for both customers. Referencing an uploaded paper by `file_id` falls outside what either platform accepts.